**How seller text is handled when many sellers share a marketplace**

No seller gets a label of its own, and no seller is exempt from fencing, the wrapping placed around tool results before they reach the model. However many sellers contribute content, all of it goes through a single fence. This is the first of the marketplace rules set down in the commerce-merchant-operations skill, which describes the reference merchant agent in the anthropics/commerce-agents repository published by Anthropic.